**Part of our pipeline calls the Claude Messages API directly and part submits batches. Who handles retries when Anthropic can't get to our encryption key?**

It depends on the API. When Anthropic can't reach your customer-managed encryption key (CMEK), failed Messages API requests return a 503 error with the code `cmek_key_unreachable`. Those are retryable, and the retrying is up to your code. The Message Batches API does the retrying for you, and it keeps going until your key is available or the batch expires, so automatic retries don't outlast the batch. Keep this separate from `cmek_key_disabled`, the 400 error that Messages API requests return while the workspace's key is disabled.